**True or false: four beliefs about MCP servers in Claude Managed Agents**

Test these statements about the MCP connector in Claude Managed Agents (beta), which links agents to Model Context Protocol (MCP) servers.

**"A very large tool result is cut off and the rest is lost."** False. Once an MCP tool's output goes past 100,000 characters (about 25,000 tokens), the platform saves it to a file in the sandbox automatically. The model sees a truncated preview and the file path, and the whole output can be read from that file.

**"OAuth is the only way to authenticate to an MCP server."** False. Credentials are kept in vaults, which are collections registered once and attached to sessions by ID. The credential types for MCP servers are `static_bearer` and `mcp_oauth`.

**"The credential's URL can differ a little from the agent's URL and still match."** True, within limits. The credential's `mcp_server_url` and the agent's declared `url` are both normalized, with scheme and host lowercased and with default ports and trailing slashes removed. Against a declared `https://tools.example.com/mcp`, the value `https://TOOLS.example.com:443/mcp/` matches. The values `https://tools.example.com:8443/mcp`, `https://eu.tools.example.com/mcp` and `https://tools.example.com/v2/mcp` do not, because a non-default port, another subdomain and another path each prevent a match. On Amazon Bedrock, AgentCore Gateways replace server URLs.

**"Turning off the MCP connector ends the sessions that are running."** False. When an organization admin turns it off in the Claude Console, existing sessions carry on without their MCP tools. As each turn starts, the session emits a `session.error` event of type `mcp_connection_failed_error` for every MCP server, so an agent with three servers produces three such errors per turn. Amazon Bedrock does not offer this Console setting.